**Q: I've been told that a model acting as judge is basically objective. If I write a rubric and let an LLM grade my Claude app's outputs, can I skip looking at the grades?**

Look at them. An LLM grader, also called a model judge, is a model that scores outputs against a rubric you supply. Such graders are convenient and usually reasonable, but they have two known weaknesses: they can be gamed, and they can fixate on surface features of an output. Before you lock in the rubric, have the person relying on the eval review some graded examples and confirm that the grades reflect what they care about. If the scores don't match their judgment, refine the rubric before finalizing it.